**We run Claude Code against a Microsoft Foundry deployment hosted on Azure, and all our MCP tools load at startup. Can I force deferred loading with `ENABLE_TOOL_SEARCH`?**

That variable can't change it. Tool search, the Claude Code feature that defers MCP (Model Context Protocol) tool definitions until Claude needs them, is not supported on Microsoft Foundry deployments hosted on Azure. Those deployments reject it on the server side. Claude Code notices the rejection and falls back to loading MCP tools upfront for that deployment, which is the behavior you're seeing.

Because the deployment itself issues the rejection, `ENABLE_TOOL_SEARCH` has no way to override it.